Suppose three coworkers share a Slack group DM with `@Claude` and one of them asks it to do some work. Claude does not become that coworker, or either of the other two. It operates under accounts of its own, which an organization Owner provisioned: the Claude app in Slack, the Claude GitHub App on GitHub, and a service account in every other connected tool. Group DMs and channels share this behavior in Claude Tag. The exception is a personal claude.ai connector, which Claude can use for one person's task after that person allows it.